Suppose an agent on Microsoft Foundry has to change its tools by value halfway through a conversation. That takes beta `inline-tools-2026-09-15`, which also handles changes by reference and applies as well on the Claude API, Claude Platform on AWS and Claude Models on Google Cloud (Anthropic managed). Changes by reference alone use `mid-conversation-tool-changes-2026-07-01`. Both belong to mid-conversation tool changes, a beta that Vertex AI and Amazon Bedrock also carry, except through Bedrock InvokeModel, per the docs. It runs on the models that take mid-conversation system messages, such as Claude Opus 5.6 and Haiku 5.5, and not on Claude Sonnet 5.